A shared channel can never turn into a side door into a person's private documents, Anthropic says, when no personal user credentials are involved. Instead of acting on behalf of a single user, Claude uses accounts that are its own: the Claude app for Slack posts, the Claude GitHub App for pull requests, and an admin-provisioned service account for warehouse queries. This arrangement applies in any channel where Claude Tag is active, under the access model that Anthropic named agent identity.